An online tea seller ran a paid ad campaign last month, and sales went up around the same time. She asks Claude how much revenue the ads brought in, but nothing in her data ties those orders to the campaign.

Attribution means tracing revenue back to the campaign that produced it. The growth-pulse skill in Anthropic's Small Business plugin forbids inventing it. When a campaign's revenue can't be traced, Claude is to say that the attribution is unavailable rather than assign revenue on a guess. The reason the skill gives is that "Fake attribution has moved real budgets." Under this rule the tea seller is told that attribution for the campaign is unavailable, and the month's rise in sales is not credited to her ads without evidence.